While tidying a repository, a developer at a furniture marketplace deletes a generated JSON file that looks like clutter. Later she edits the prompt of her listing-description agent, syncs again, and ends up with a second copy of the agent.

The file was `claude-lock.json`, where `ant apply` stores the IDs of the Claude Managed Agents resources that it created. Without it, the next `ant apply` creates duplicates. It belongs beside the definition files, and in a repo both get committed.

Her web app should not read the lockfile while running, though. She copies the IDs that the app needs, the agent's and the environment's (plus the deployment's for a scheduled agent), into the app's config or env vars once. Entries are keyed by the path that the plan printed, for example:

```
resources["./agents/listings.md"].id
```